A vector store that expects unsigned bytes can be matched by two quantized Voyage AI formats, and one that expects signed bytes by two others. On the unsigned side, `uint8` gives 1-byte integers from 0 to 255, and `ubinary` gives `uint8` integers packed with single-bit values. On the signed side, `int8` spans -128 to 127, and `binary` packs single-bit values into `int8` integers. Each is requested through `output_dtype`, and availability depends on which model is used.